An architecture firm's permit-checking tool follows agent sessions over a live stream in its web view and through push notifications in a background worker. A refactor merges both paths into one routing table of event names. The web view still works, but the worker now ignores everything.

Claude Managed Agents has two separate namespaces whose names look alike. SSE (server-sent events) stream types include `session.status_idle` and `span.outcome_evaluation_end`. Webhooks use `data.type` values such as `session.status_idled` and `session.outcome_evaluation_ended`. SSE constants should not be reused in a webhook handler, which needs its own names. In Python, with `event` returned by the SDK's `client.beta.webhooks.unwrap()`:

```python
match event.data.type:
    case "session.status_idled":
        handle_idle(event.data.session_id)
    case "session.outcome_evaluation_ended":
        handle_graded(event)
```

The tool should keep one table for the stream and another for the webhook.